**The `cwd` relevance signal in Claude Code**

`cwd` is a field in the `relevance.signals` object of a plugin's entry in `marketplace.json`. Signals are patterns that Claude Code tests against the current session to decide whether to suggest a plugin, and `cwd` holds glob patterns for the session's working directory. It differs from the other signals (`cli`, `hosts`, `filesRead` and `manifestDeps`) in its timing: `cwd` alone can match at session start, before the user has sent a first message.

```json
"relevance": { "signals": { "cwd": ["infra"] } }
```